**A zero that proves less than it seems**

A bike-share operator's developer finishes every deploy of the company's prompt-screening server the same way: open claude.ai, see no failures listed, and close the ticket. One afternoon the server's own logs are full of crashes while that screen still shows nothing wrong.

The screen is the endpoint health area on the Inference hooks settings page. Inference hooks, available only to Claude Enterprise organizations, hold prompts and tool calls until your AI security server returns an allow or deny verdict. The health panel is best-effort. When Anthropic can't read its counters, it displays zero failures and an empty error list, and it gives no warning that the read failed.

An empty panel can therefore mean a working server or missing data. Before closing the ticket, confirm in the server's own logs that it is receiving requests and returning verdicts.